When a model's answer can be verified by an exact comparison with the expected answer, or by looking for a key phrase inside it, a program can do the checking. No other way of grading an eval (a test that models take) is as quick or as reliable, and it handles any number of test cases. In Claude Academy's Introduction to Evals course this method is named code-based grading.